**Q: I'm building an MCP server that returns time-series numbers. I'd love for Claude Code to chart them, but I don't want a wall of data in the tool's output. Is there a way?**

There is. Claude Code 2.1.359 (January 5, 2027) added `_meta["anthropic/chart"]` on MCP text blocks. Your server puts the data under that key on a text block, which sends it for Claude to chart without adding it to the tool's output.

That version also widened where charts appear. It added charts in the terminal and in VS Code on Bedrock and Vertex AI, and it added charts in WSL terminals. Users of your server in those environments need 2.1.359 or later to see them.